**Q: How much notice do I get for MCP Financial Services Interest Group meetings, and what rules apply once I'm in the room?**

Calendar entries for meetings of the Financial Services Interest Group (FSIG), part of the Model Context Protocol (MCP) community, are published at least seven days ahead. The meetings are open to all. Two policies apply to them: the MCP Code of Conduct and the MCP Antitrust Policy. Under the Antitrust Policy, competitively sensitive or non-public business information is out of scope for the group. That covers pricing, costs, margins, customer lists, market segmentation and competitive strategy, so leave those details out of any experience you share at a meeting.